# Worked example: fewer approvers for low-risk changes in Claude Approvals

A team on an Enterprise plan uses Claude Approvals, which is in public beta for Team and Enterprise plans. It wants two people on each pull request, and one when the change is low risk. Its custom classifier, `repo/change_risk`, has a single output, `risk`, with the values `low`, `medium`, and `high`.

**Stage one: observe.** The team lists `repo/change_risk` under `advisory` on a rule in the root `.claude/approvals.yml`. That rule has a `verdict`, and its `paths` match the files to be judged. During this stage each run is billed, but the answers affect no decision.

**Stage two: depend on it.** Once the ratings look trustworthy, the name moves into a condition. Either the rule's own `if` or the `if` of an `override` can hold it, and the team picks an override:

```yaml
# .claude/approvals.yml
version: 1
rules:
  - purpose: "Two people. One is enough when the risk is low."
    paths: ["**"]
    verdict: { claude: comments, seats: 2 }
    override:
      - { if: "repo/change_risk = low", verdict: { claude: comments, seats: 1 } }
```

A `low` answer brings the requirement down to one seat. For `medium` or `high`, two seats remain. When a run produces no answer, the rule's own verdict applies, which is why the stricter `seats: 2` sits on the rule and the relaxed one sits in the override.

The bare name works here because a name alone reads the classifier's only output, as `"repo/change_risk <= medium"` also does. A definition with several outputs has to be read by output name, in the style of `"repo/api_review.breaking = yes"`.